**Memo to solutions engineers: answering "does my cloud have Claude citations?"**

Customers who buy Claude through a cloud provider often ask whether they lose citations, the feature that attaches exact supporting passages from their documents to Claude's claims. Use the answers below, grouped by the provider that the customer names.

*"We're on AWS."* Three routes qualify, and their names are easy to blur together: Amazon Bedrock, Amazon Bedrock (bedrock-runtime), and Claude Platform on AWS. You may want to learn which one the customer uses, but the citations answer is identical across the three. The Messages API has the feature, for all models.

*"We're on Google Cloud."* Claude Models on Google Cloud exists in two forms, one labeled Anthropic managed and the other Google managed. Who manages the offering makes no difference here. Either form provides citations by way of the Messages API, on all models.

*"We're on Microsoft Foundry."* The listed support matches that of the first-party Claude API: status Available, in the Messages API, for all models.

After the cloud question, ask which API the customer plans to call, because that is where the answer can turn into a no. Managed Agents does not offer citations. Customers sometimes follow up by asking which model would unlock the feature there. Explain that availability is tied to the API: every model can cite through the Messages API, and no model choice brings citations to Managed Agents.